**Our platform team has a rule that every environment mirrors production exactly, so staging runs the same fixed Agent Skill versions as prod. Is that the right setup?**

For Agent Skills, the two kinds of environment should differ. Development and testing should use the latest versions of Skills, because their job is to validate changes before those changes are promoted to production. A test environment fixed on the version that is already live never exercises the new one.

Production takes the opposite approach and pins each Skill to a specific version. The mechanism is the `version` value in a request: omitting it uses the latest version, which suits testing. In production, omitting it means any workspace member's upload immediately changes what agents run.